A developer on a fitness-coaching app is puzzled. Her Python SDK script reaches the Claude API using the OAuth token from her `ant` CLI login, yet her hand-written curl request with that token comes back 401.

One difference between the two is worth testing. When the Python and TypeScript SDKs authenticate with an OAuth or federation token, they add the header `anthropic-beta: oauth-2025-04-20`. A raw HTTP request carries only what she writes into it. Anthropic's documented curl call to `/v1/messages` with an OAuth token includes no OAuth beta header, so she had no reason to start with one. After a 401, the thing to try is adding it beside the bearer token:

```sh
-H "Authorization: Bearer $(ant auth print-credentials --access-token)" \
-H "anthropic-beta: oauth-2025-04-20"
```